**Q: Someone on my team says Claude Opus 5.6 gets shut off on December 21, 2027. Is that a hard deadline?**

A: No, that date is a floor, not a scheduled shutdown. The retirement commitment for Claude Opus 5.6 (`claude-opus-5-6`) is "not sooner than December 21, 2027," which means the model won't be retired before that day, but the day itself isn't announced as the end.

For context, Anthropic released Claude Opus 5.6 on December 21, 2026, with the status Active (latest). The earliest possible retirement therefore falls exactly one year after the release. In your planning notes, record December 21, 2027 as the earliest date on which retirement could happen rather than as a confirmed end date.